Contractors are vetted like everyone else who works under Red Team Access or Specialized Access in Anthropic's Cyber Verification Program. Each Approved User needs a passed identity check, plus a criminal-history check wherever the law allows one. In places where local law restricts criminal checks, verification of identity, right to work, or employment is accepted. A person with government vetting or a clearance already meets the rule, which is titled Background Checks. Government entities may also cover it through a FISMA Authority to Operate with an annual independent Inspector General assessment against NIST SP 800-53, or an equivalent national scheme.